An on-call tooling engineer, Marcus, wants his agent to hear about new incidents quickly, but he dislikes keeping sockets open all day. The MCP Events extension (SEP-3415, created 2026-10-05) offers three delivery modes, and its non-normative client SDK guidance sets out the trade-offs and the conditions for choosing each.

Webhook suits Marcus best: it has low latency and does not tie up a persistent connection. The SDK picks it when the client has `WebhookConfig` set and the server lists webhook for that event type. Push is also low latency, but it requires holding a connection open. It is chosen when the server lists it and the transport supports streaming, meaning stdio, or HTTP when webhook is not configured. Poll is the last preference and needs neither server state nor a persistent connection.

```python
client = MCPClient(
    server_url="...",
    webhook=WebhookConfig(url="https://proxy.example.com/hooks/client123"),
)
```